A company with established templates and best practices can have them steer the AI agents working on its migration. Every agent follows that material, and the work happens in an instance isolated to the company. This option, listed as "Bring your own playbook," belongs to Tessera AI, an enterprise transformation platform powered by Claude and listed on the Claude Marketplace.